A freelance web developer uses Claude Code for jobs of very different sizes: renaming a CSS class in the morning, reworking a checkout flow after lunch. He has been typing "answer quickly" or "think really hard" into his prompts to adjust how much work Claude puts in.

Claude Code has a setting for this, called the effort level. He chooses it by running:

```
/effort
```

Six levels are available:

- **low**: fewer tokens, faster
- **medium**
- **high**: more tokens, more intelligence
- **xhigh**
- **max**
- **auto**: Claude chooses per request

For the class rename, low gives him a faster result with fewer tokens. For the checkout rework, high spends more tokens for more intelligence. On a day when small and large requests alternate and he does not want to keep switching, auto lets Claude choose for each request.